The message `Invalid signature in thinking block ... bound to a different conversation` is a Claude API 400 for edited history replayed with thinking blocks. It applies on every account for Claude Opus 5.6, Claude Sonnet 5.6, Claude Fable 5.2 and Claude Mythos 5.2. Under preserved thinking, it applies to Claude Opus 5.5, Claude Sonnet 5.5, Claude Haiku 5.5, Claude Fable 5.1 and Claude Mythos 5.1. The lasting fix is an append-only transcript. Edits give way to mid-conversation `role: "system"` or tool-change messages, turn-scoped `clear_at` reminders that are never deleted, server-side context editing and summary-only compaction.